**IAM permissions for Claude Code on Amazon Bedrock**

An identity that runs Claude Code through Amazon Bedrock needs an IAM policy with two statements. The first covers models and inference profiles, and the second covers AWS Marketplace subscriptions.

```json
{
  "Version": "2012-10-17",
  "Statement": [
    {
      "Sid": "AllowModelAndInferenceProfileAccess",
      "Effect": "Allow",
      "Action": [
        "bedrock:InvokeModel",
        "bedrock:InvokeModelWithResponseStream",
        "bedrock:ListInferenceProfiles",
        "bedrock:GetInferenceProfile"
      ],
      "Resource": [
        "arn:aws:bedrock:*:*:inference-profile/*",
        "arn:aws:bedrock:*:*:application-inference-profile/*",
        "arn:aws:bedrock:*:*:foundation-model/*"
      ]
    },
    {
      "Sid": "AllowMarketplaceSubscription",
      "Effect": "Allow",
      "Action": [
        "aws-marketplace:ViewSubscriptions",
        "aws-marketplace:Subscribe"
      ],
      "Resource": "*",
      "Condition": {
        "StringEquals": {
          "aws:CalledViaLast": "bedrock.amazonaws.com"
        }
      }
    }
  ]
}
```

The first statement grants four `bedrock:` actions across three kinds of resource: inference profiles, application inference profiles, and foundation models. An administrator who wants tighter permissions can limit the `Resource` list to specific inference profile ARNs. These `bedrock:` actions don't cover Mantle, the Bedrock endpoint that serves Claude through the native Anthropic API shape, because Mantle has its own actions under the `bedrock-mantle:` prefix.

`bedrock:GetInferenceProfile` has a specific job. With it, Claude Code can resolve an application inference profile ARN to the foundation model behind it, and it uses that model to select the correct request shape.

The second statement, `AllowMarketplaceSubscription`, allows viewing subscriptions and subscribing. Its resource is `"*"`, but the condition restricts it to calls where `aws:CalledViaLast` equals `bedrock.amazonaws.com`.

As for where the policy lives, the recommendation is to create a dedicated AWS account for Claude Code, which simplifies both cost tracking and access control.